**What happens between the browser, your back end and `auth.claude.com`**

Three participants take part when a customer agrees to pay for your product's Claude API requests. Your back end prepares a user profile (its record for the customer) one time and keeps the ID. After the customer's click, it pushes an authorization request to `auth.claude.com` and sends the browser there, where the person signs in, picks an organization and approves. The browser returns carrying a code. Once `state` and `iss` pass your checks, the back end trades that code for a connection ID and OAuth tokens and saves them. This exchange links a customer in Linked billing, a Claude Platform OAuth beta.